Downloading a service account key file and storing it as a pipeline secret is how Daniel, a data engineer, has always connected GitLab to Google Cloud. He has lost track of several such files and doesn't want another one just to let Claude work on his repository.

Claude Code GitLab CI/CD, in beta and maintained by GitLab, avoids that on Google Cloud's Agent Platform. Its jobs impersonate a service account via Workload Identity Federation (WIF), so they authenticate without storing keys. Daniel's setup has four steps:

1. Enable the IAM Credentials API, the STS API and Google Cloud's Agent Platform API.
2. Create a Workload Identity Pool and provider for GitLab OIDC.
3. Create a dedicated service account with Google Cloud's Agent Platform roles.
4. Grant the WIF principal permission to impersonate that service account.